Seamless, a plugin for Claude in the claude.com marketplace, includes `get_credits` and `get_activity_feed` among its listed tools. The two appear next to tools for campaigns, lists, saved searches, email drafts, templates and tasks. According to the listing, Seamless.ai connects prospecting, outreach, and campaign management for B2B companies.